A developer reading a sandbox pod's startup logs sees 404 responses from the dispatcher, and on another pod a 410. She needs to know which one is worth retrying.

Both come from the `GET /work-item` route of `cma-dispatcher` (anthropics/anthropic-cli), which a pod's `fetch` container calls to collect its CMA session's work. A 404 means nothing is assigned to the pod yet, and the caller should retry. A 410 means the pod's work item is closed, and the pod must not expect another.

On success the route returns these fields:

```
{"session_id","work_id","secret","base_url","environment_id"}
```

The `secret` field is the work queue's secret payload verbatim. That payload embeds the session-scoped token. The environment key stays with the dispatcher alone.